# Postmortem: an export that stopped early and shuffled its turns

An internal job copied Cowork cloud transcripts from the Compliance API endpoint `GET /v1/compliance/apps/sessions/remote/{session_id}/messages` (Claude Enterprise only) into a warehouse. Four defects were found.

**Long sessions were cut short.** The job requested `limit=1000`, the highest allowed value (the default is 100), and stopped when a page held fewer messages. A page can end early once the response hits its size limit, so a short page proves nothing. The job now passes each `next_page` value back as `page` and finishes only when `next_page` is `null`.

**Some neighboring messages swapped places.** Rows were sorted by `created_at`. That field is a commit timestamp, and consecutive messages may tie or be slightly inverted. The API's own order, oldest first unless `order=desc` is passed, is the one to keep, so the job now stores each message's position as received.

**Unreturnable messages looked like ordinary ones.** Every message has an `id`, a `role` of `user` or `assistant`, a `created_at`, and a `content` array of `text`, `tool_use` and `tool_result` blocks. The job ignored one more field: `content_unavailable`, which is `true` when the content cannot be returned at all, for example because it exceeds size bounds. That flag now has its own column.

**The email column was always empty.** It was read from the response's `session` envelope, where `user.email_address`, `started_by_user` and `claude_project_id` are always `null`. These three now come from the list endpoint, `/v1/compliance/apps/sessions/remote`. `scheduled_task_id` needed no change, because the envelope and the list report the same value.